**Decision guide: questions to ask while building a long-running agent**

These questions reflect the practices of the Outtake team, which built the Recon Agent, an autonomous cyber investigator, on Claude. Anthropic published them on July 22, 2026. A harness here means the memory, tools, skills and guardrails that surround an agent.

**Do you know what "good" looks like?** If not, be the agent first. Run the real task yourself and pull domain expertise from customers and design partners. The result is a fixed standard that every later iteration is held against.

**Is each piece of complexity earned?** Find the simplest version that works, then automate piece by piece. Add complexity only when results justify it, the same discipline that applies in traditional software.

**Is your harness matched to the workload?** While assumptions still need testing, validate them fast in Claude Code. Once you need lower-level control over memory, context and sessions, graduate to the Claude Agent SDK. Do not rebuild the agent loop yourself.

**Where should the agent be constrained?** Hardcode guardrails at the orchestration layer, and keep those constraints from reaching into low-level judgment calls. In Outtake's view, the improvisation space is where the best results come from.

**Must a behavior happen on every run?** If so, take it out of the prompt and make it part of the guardrails. Prompts provide flexibility when needed, while hardcoding where possible ensures stability. Jack Hayford, engineering lead for Outtake's agent platform, said the agent then does not have to think about that behavior anymore, which leaves more context space and attention for areas where it can thrive.